A notification that a Claude Code subagent couldn't deliver should be sent from the main conversation instead. Tell Claude to move the sending there, out of the subagent (an agent that runs separately from the conversation you are typing in). You can recognize this case by the text that the subagent returns: `Not sent — there was no way to deliver this notification`.